**Python Claude Agent SDK: how do I run setup code when a session begins? I'd like to keep it in Python rather than in a shell script.**

Use the first message from `client.receive_response()` as your trigger, and run the initialization logic when that message arrives.

The workaround is needed because the Python SDK has no `SessionStart` callback hook. Its `HookEvent` type leaves out `SessionStart` and `SessionEnd`, so in Python those events are available only as shell command hooks defined in settings files such as `.claude/settings.json`. The TypeScript SDK differs: there, `SessionStart` can be registered directly as an SDK callback hook.